A script that sends test traffic to a Claude Platform workspace, to confirm that objects arrive in its customer-owned bucket, should be ready for one particular failure. During this check for Enterprise Frontier Safeguards (EFS), which is in beta, a Messages API request may return a 503 error that calls for another attempt a minute later. You can recognize that case by its error code, `storage_not_ready`.